A travel-booking company runs its own polling workers for itinerary agents. Their hand-made credential is nearing the end of its year, and the developer wants a replacement for the same environment, along with the new expiry date for the team calendar.

Self-hosted Claude Managed Agents creates environment keys, the credentials that polling workers use, through the `mint-key` command of the admin CLI at the top of the release archive. Pass the environment's ID as `-env`:

```bash
echo "$ANTHROPIC_API_KEY" | ./cma-server-admin mint-key \
  -base-url http://127.0.0.1:8400 -env env_01595EKxaaTTGwwY3kyXdtbs -key-file -
```

Here `ANTHROPIC_API_KEY` holds the server API key, and the local address requires a running port-forward. The command prints the new key, and it prints the key's ID and expiry on standard error. The developer reads the calendar date from that standard error output.